Esc acts on the agent, while Ctrl+C acts only on your terminal. In the terminal view of `ant beta:sessions connect` (`ant` CLI 1.32.0 or later), Esc sends a `user.interrupt` event that interrupts the agent while it is running. Ctrl+C detaches, and so does Ctrl+D when the input line is empty. A detached Claude Managed Agents session carries on running, and its full history loads the next time you connect to it.